**Worked example: sourcing developers with Crustdata and Claude**

A recruiter needs to fill a software engineering role and has added the Crustdata plugin from the Claude marketplace.

Her first request gives Claude a job title, a set of skills and a city. Crustdata supports this kind of candidate sourcing, since it finds candidates by title, skills, work history, education and location. Its people search tools include `crustdata_people_search_db_v2`, `crustdata_people_search_live_v2` and `crustdata_people_search_semantic`, along with `crustdata_people_search_developers` and `crustdata_people_search_researchers`.

Next she narrows by background. Several of her best past hires studied at the same university, so she asks for that school's alumni. The plugin searches the alumni of a school or of a company, so the same request would work for the former staff of an employer that she respects.

She then asks about movement at a competing firm. Crustdata shows who joined a company, who left and where they went, and the people who left give her more names for the shortlist.

Once the shortlist is settled, she asks Claude to enrich it, which means adding details to people whom she has already found. The plugin's tools for enriching and identifying people include the following:

- `crustdata_people_enrich_v2`
- `crustdata_people_contact_enrich`
- `crustdata_batch_person_contact_enrich`
- `crustdata_person_identify`
- `crustdata_github_enrich`